**Sending `/login` to your own gateway**

When a developer runs `/login` in Claude Code, an administrator can make that sign-in go to the organization's Claude apps gateway. Two pieces of information are needed on the device: that the login method is the gateway, and the address where the gateway lives. In `managed-settings.json`, the method is set with `forceLoginMethod` and the address with `forceLoginGatewayUrl`. A file for a gateway at `https://claude-gateway.internal.example.com`, including the `parentSettingsBehavior` key that Claude Desktop's embedded sessions rely on, looks like this:

```json
{
  "forceLoginMethod": "gateway",
  "forceLoginGatewayUrl": "https://claude-gateway.internal.example.com",
  "parentSettingsBehavior": "merge"
}
```